A team that runs staging and production in separate Google Cloud projects can't take a turn paused in staging and finish it in production on Claude Models on Google Cloud (Google managed). The limit comes from token scope in Resumable Messages, a beta feature. Ordinarily, the organization and workspace that received a resumption token are its only permitted users. On this platform the Google Cloud project stands in for that pair, so the resuming request has to come from the project that got the token.